Every night a subtitle-translation service polls its retired Amazon S3 bucket with the Python SDK, planning to dismantle it once the status flips:

```python
client = anthropic.Anthropic()

storage = client.beta.organization.external_storage.retrieve(
    "estrg_01SDCCSbTxrXDpWc1phhtcfK"
)

print(f"status: {storage.status.type}")
```

The script keeps printing `draining`, and waiting will not change that. In Enterprise Frontier Safeguards (EFS, in beta) customer-owned storage, **Draining** means that a workspace used the bucket before and none uses it now. The status has no timer. It ends when the team deletes the storage destination (the bucket's entry in the Claude Console) or selects the bucket for a workspace again.

On Claude Platform on AWS, deletion is unavailable once a workspace has used the destination, so it goes on showing **Draining**. A team there should plan to keep both the bucket and Anthropic's access to it.